**Q: Transcript line for my MCP task ends with `outcome unknown.` Safe to call the tool again?**

Not yet. In Claude Code, an MCP task is a long tool call that runs as a job on an MCP (Model Context Protocol) server. A transcript line ending in `outcome unknown.` means that Claude Code stopped following the task. It doesn't tell you whether the job finished, so a second call may repeat work that the server already did.

Before calling the tool again, find out from the server what was done. One way is to ask Claude to use that server's other tools to look up the outcome.